`CMA_STORE__CREDENTIALS_ENCRYPTION_KEY` holds 32 random bytes in base64, which a self-hosted Claude Managed Agents server on `store.backend: postgres` uses to encrypt the credentials stored in its database. The Docker Compose and Kubernetes installs set it. It is environment only, so writing `store.credentials_encryption_key` in the settings file prevents startup. A missing key also prevents startup unless `store.allow_unencrypted_credentials` (default `false`) is `true`, and then credentials are stored in plain text. Some deployments, such as Docker Compose, need the key even with that setting.